**Discovering AI projects and spotting risky roles**

A cloud security analyst at a manufacturer keeps a hand-written list of the company's AI projects. It is always out of date, and she has no idea whether some colleagues hold more privileges than their work requires.

The Wiz connector for the Claude Compliance API fits her situation. It lets an organization discover AI projects, models, and users. During discovery it also identifies security risks, such as elevated roles or sensitive data within knowledge bases.

The Compliance API is available to Claude Enterprise plans and Claude Platform customers, with different data for each. Claude Enterprise exposes conversation content, including chats, uploaded files, and projects, while Claude Platform exposes activity feed events only. In a Claude Enterprise organization, the Primary Owner alone can enable the API, from Organization settings > API. An access key is then created and used to connect Wiz.